Legacy ZDR is the only arrangement under which any part of Claude Managed Agents is eligible for Zero Data Retention (ZDR), and the exception covers self-hosted Managed Agents alone. Outside that case, the feature, which is in beta on the Claude API and Claude Platform on AWS, is not eligible for ZDR. Managed Agents sessions are stateful resources, and each session's transcript persists until you delete it.